**Splitting usage by payer happens in your own code**

Anyone hoping to ask for "customer-paid only" or "paid by us only" will find no such option in the Usage and Cost Analytics API, and no column in the response states who was billed. An app using Linked billing, a Beta Service within Claude Platform OAuth, sorts this out after fetching rows from the cost endpoint. A positive list price paired with zero cost to you typically points to a row that the customer paid in full. Those two numbers are found in `list_amount` and `amount`.